**A "no" that the product has to back up**

Someone reviewing a feature built on Claude checks two things about the product's customers: whether they can word their own instructions to Claude, and whether they can obtain any output they request. If either ability is missing, and the product itself enforces that gap, Claude Platform classifies the offering as non-promptable. A restriction the product fails to enforce doesn't count toward that result. When customers have both abilities, the offering is called promptable.